Analytics on a view, a share link, a document or a whole data room (a secure workspace for deal documents) each have a tool named for them: `get_view_analytics`, `get_link_analytics`, `get_document_analytics` and `get_dataroom_analytics`. A separate tool is called `get_visitor`. All five are listed in the Claude marketplace as tools of the Papermark plugin, which connects Claude to Papermark data rooms.